**A plugin eval summary that lacks `W/OUT`**

A missing `W/OUT` column in the summary of Claude Code's `claude plugin eval` means there are no results from runs without the plugin. First check whether every case resumes a transcript with `context.history_file`. Such cases default to one arm rather than a with-and-without pair, and the absence is normal. Otherwise the command most likely failed to find a plugin for the case, which is also the usual reason behind the failure "ablation requested but no plugin resolved". The remedy is to state the route from the case directory to the plugin directory in the case itself, as in `plugins: ["../.."]`.